**When is `"multiagent": null` the right update?**

*A teammate used it to remove the advisor from one Claude Managed Agents (beta) agent. Can I copy that for mine? Both have the `coordinator` type, but mine also lists two workers.*

Not for yours. An agent on the older `coordinator` type holds its advisor (the model its primary thread consults for guidance) as an entry in the `agents` list, and there are two removal routes:

- If the advisor was the only entry, send `"multiagent": null`.
- Otherwise, send the `multiagent` block again, still typed `coordinator`, with the advisor entry left out of `agents`.

Your two workers put you in the second case. Avoid sending a `multiagent_20261001` block with `"advisor": {"type": "disabled"}` to this agent, because the type change drops `agents` and defaults `subagents` and `workflows` to on.